To follow one usage credit spend limit through its life in the Claude Compliance API, read the activity feed at `GET /v1/compliance/activities` and match records on the limit's tagged ID. A new limit appears as `extra_usage_spend_limit_created`, a change to it as `extra_usage_spend_limit_updated`, and its removal as `extra_usage_spend_limit_deleted`. The tagged ID that links them sits in `spend_limit_id` on each of the three types, although any given record may omit it or set it to null.